Action Input is the trace line that shows what a LlamaIndex `ReActAgent` passes to its tool in the Claude Cookbook "Multi-document agents" notebook (Python, published March 2, 2024, LLM set to Claude Opus 5.5). Its form is a dictionary with one key, `{'input': '...'}`. The string inside may differ from what the user typed, because the agent can reword the question. For the query "Who and when was Houston founded?", the Houston agent logged the following.

```text
Action: vector_tool
Action Input: {'input': 'Who founded Houston and when was it founded?'}
```